**Q: I added the `mnt` line to `/etc/synthetic.conf` for my self-hosted Claude Managed Agents worker's memory stores. Must I reboot the Mac now?**

A restart isn't needed. Run `apfs.util` with the `-t` option, which creates the `/mnt` link from the line that you added:

```bash
sudo /System/Library/Filesystems/apfs.fs/Contents/Resources/apfs.util -t
```

Then confirm the result:

```bash
ls -ld /mnt /mnt/memory
```

The first line should end with `/mnt -> System/Volumes/Data/mnt`. The second should show the worker's user as the owner of `/mnt/memory`. When both match, you can start the worker. Anthropic has tested this setup on macOS 26.7.1 with the `ant` CLI worker, and the feature is in beta on the Claude API.